A developer building on the Claude Agent SDK has two items on his list. He wants every agent in his system to follow the same method for analyzing sales data. He also wants one worker that inspects code separately from the main conversation and cannot change any files.

Anthropic's "Skills explained" guide, dated March 5, 2026, assigns these needs to different tools. The analysis method is expertise that any agent can apply, so it belongs in a Skill, a folder of instructions, scripts and resources that Claude loads when relevant. The inspector needs independent task execution, specific tool permissions and context isolation, which is the case for a subagent, a specialized assistant with its own context window. The guide's example is a code-reviewer subagent with access to the Read, Grep and Glob tools but not Write or Edit.